**Session statuses in Claude Managed Agents**

The status of a Claude Managed Agents session (beta, header `managed-agents-2026-04-01`) takes one of four values:

| Status | Meaning |
| --- | --- |
| `idle` | The agent is waiting for input. |
| `running` | The agent is actively executing. |
| `rescheduling` | A transient error occurred, and a retry happens automatically. |
| `terminated` | The session has ended. |

The Python SDK exposes the value on a retrieved session, where `client` is the SDK client and `session` is an existing session:

```python
retrieved = client.beta.sessions.retrieve(session.id)
print(f"Status: {retrieved.status}")
```